**Background shell killed while I was away**

*I left a background shell command running in Claude Code on Linux, came back later, and it was gone. What killed it?*

Memory pressure is one possible cause. On macOS and Linux, Claude Code by default terminates background shells when two conditions both hold: the operating system reports critical memory pressure, and the session has been idle for 30 minutes with no turn or subagent running.

Setting `CLAUDE_CODE_DISABLE_BG_SHELL_PRESSURE_REAP` to `1` stops that termination. It requires Claude Code v2.1.193 or later.

```bash
export CLAUDE_CODE_DISABLE_BG_SHELL_PRESSURE_REAP=1
claude
```

On Windows the variable has no effect, because Windows has no memory-pressure signal.